An extra underscore is the reason that wrapping a Model Context Protocol (MCP) server as Claude Managed Agents (beta) custom tools in Python calls for `mcp>=1.24`. Releases before 1.24 called the connection function `streamablehttp_client`, and that release changed the spelling. Both the script that declares the tools and the sandbox worker rely on the current one:

```python
from mcp.client.streamable_http import streamable_http_client
```

The imported function, `streamable_http_client`, opens the connection to the server's URL.